**Questions and answers: World Wide Technology's technical adoption of Claude**

*What kind of company is World Wide Technology?*
WWT is a large, privately held global technology solutions provider, and Anthropic's Claude Code customer case study gives its location as North America. It has more than 35 years of experience. Its offerings cover AI and data, cloud, cybersecurity, networking, data center and automation solutions for enterprises, public sector organizations and service providers.

*Who at WWT used Claude first, and when?*
The engineers did. WWT began using Claude in February 2026, at a point when Claude Opus 4.5 had already changed what its engineers expected from AI-assisted development. The company built an AI-native engineering summit around that model.

*What did engineers find different about it?*
Marc DeSantis, Senior Director responsible for WWT's AI Center of Excellence, said the coding tools engineers had tried before were falling short. Claude, by his account, could work as an agent, meaning that it carried a coding task through many steps instead of suggesting code one line at a time. "All the things that we've been talking about for the last two years are actually real now," he said. "We can actually start to use agent coding, and not just line-by-line autocomplete."

*How does Claude reach WWT's company data?*
Two paths exist. Structured data comes in through endpoints, and unstructured data comes in through a dedicated platform. Both feed MCP servers.

*What controls who sees that data?*
The MCP servers sit behind gateways, and the gateways control who can see what.